One database column named `position` stores every saved reference in a language school's reading app. It held up while lessons were pasted stories, then produced nonsense once PDF workbooks and line-by-line dialogues joined the library.

The app uses citations on the Claude API, the feature that ties Claude's claims to passages in supplied documents, and the unit of location changes with the document type:

| Document type | Location unit | Counting starts at |
| --- | --- | --- |
| Plain text | Character indices | 0 |
| PDF | Page numbers | 1 |
| Custom content (blocks you supply) | Block indices | 0 |

A stored 3 therefore means the fourth character of a story, the third page of a workbook, or the fourth block of a dialogue. End values are exclusive in all three cases. The fix is to save the unit together with the start and end values.